**Building deep agent trees from saved metadata**

Constructing an agent tree that reaches depth 2 or beyond from metadata persisted on disk is a task that the Claude Agent SDK for TypeScript addressed in release 0.3.202. A developer working from that stored metadata has a field on subagent session messages intended for the job. The field added in that release is `parent_agent_id`.